A junior accountant exports a list of purchase lots for one wallet, adds up the quantities, and gets a number that does not match the balance on screen. He assumes something is broken.

The mismatch is expected. The TRES Finance Cost Basis Stack Per Wallet report shows individual tax lots, not the current wallet balance, so its quantities may differ from the Assets UI. The tres-report-advisor catalog in the TRES Finance plugin for Claude Code states this directly.

The report belongs to Cost Basis Reports, has API type `COST_BASIS_STACK_PER_ACCOUNT`, and consists of one raw_data tab with 22 columns. These include Purchase Date, Purchase Price ($), Remaining Quantity (T), Original Quantity (T), Unrealized Gain ($), Impairment ($), Fair Value ($) and Cost Basis Method, where T means token units. For current balances, the catalog treats Asset Balances as the report that matches the Assets UI.